Email on the server is something to set up first if you want alerts from risk detection in self-hosted Claude Managed Agents. Risk detection is turned on in the console on your server, where you also choose the agents that it reviews. The results of each check appear on the **Risk detection** page of that console. Getting email alerts too depends on the server having email set up.